**Q: I'm new to this, so bear with me. Lots of our shoppers browse as guests. If one of them asks the assistant "where are my past orders?", how is that supposed to work with the commerce-builder scaffold?**

A: The `/scaffold-commerce-agent` command in the commerce-builder plugin (repo anthropics/commerce-agents) treats this as an exception you map yourself. When a read needs a signed-in customer and the session is anonymous, as with order history for a guest, the backend raises its own exception. The executor's `domain_error` hook, which translates backend exceptions for the model, then tells the model to ask the customer to sign in. You put that mapping in an executor subclass and pass it as `executor_class=`. Without it, the raise would reach the model as the executor's `unavailable_text`.